**Finding the Anthropic models offered in a Bedrock region**

To see which Anthropic models Bedrock offers in one region, a developer uses the AWS CLI and supplies three things: the region, the provider, and a query parameter that returns model IDs. For `us-west-2`, the command with the first two in place is:

```
aws bedrock list-foundation-models --region us-west-2 --by-provider anthropic
```

The query parameter for model IDs goes on the same command. The Claude Cookbook RAG guide's evaluation, dated July 2, 2024, identified `list-foundation-models` with these options as the correct method.